Anthropic's dcf-model skill in the financial-services repository has Claude spot-check three things before delivering a discounted cash flow (DCF) model. It tests one free cash flow (FCF) formula to see whether it references the correct assumption rows. It changes the case selector, the cell that picks Bear, Base or Bull, to confirm that the consolidation column holding the selected scenario's values updates. It also verifies that revenue formulas reference that consolidation column rather than nested IF formulas.